**Connecting Claude to preclinical research tools**

Life science researchers who want Claude to search the literature, analyze genomics data or prioritize targets during early-stage R&D need it linked to preclinical tools and databases. Anthropic packages those connections as the Bio-Research plugin, published on GitHub in anthropics/knowledge-work-plugins. Researchers have two ways to run it: inside Claude Cowork, or as a direct installation in Claude Code.